A new financial analyst has opened Claude on his first day and is unsure how to phrase a question about company numbers. The Claude marketplace listing for WisdomAI, a plugin for answering questions from governed enterprise data, offers example prompts in plain language. To query governed business data, it suggests "How did Q3 net revenue track against plan in EMEA?" To trace an answer to its definitions and sources, it suggests "Which definition of net revenue was used, and what data did it come from?" To see what is available, it suggests "What data do I have access to, and which metrics are defined for finance?" Since he does not yet know the company's data, he might start with that last prompt.